On her first day with a team that makes Linux meeting-room displays, Lucía needs to find where the sample Zoom video project keeps its build settings, its session settings and the finished program.

The Zoom plugin's SDK wrappers guide in `anthropics/knowledge-work-plugins` lays out a project named `videosdk-linux-qt-quickstart`. At the top level, beside `README.md`, sit a run script called `run_qt_demo.sh` and a `src/` folder. Inside `src/` she finds:

- `CMakeLists.txt`, the Qt6/Qt5 build config
- `config.json`, the session config
- `include/`, the Zoom SDK headers
- `lib/`, the Zoom SDK libraries
- `bin/`, the build output, which holds the `VideoSDKQtDemo` executable

Lucía therefore looks in `src/CMakeLists.txt` for how the Qt app is built, in `src/config.json` for session settings, and in `src/bin/` for the compiled demo. The run script is the one item of these that lives outside `src/`.